**Seeing what Claude is reading and writing during a task**

Midway through a reconciliation, a user may want to know whether the journal entries spreadsheet exists yet, or which of the supplied files Claude is drawing on. Claude Cowork answers both questions in its sidebar. Newly created files appear, as Claude generates them, in the Outputs panel. The source files in use are listed in the Context panel.